**Q: New to vim, but trying Claude Code's vim editor mode. How do I copy, paste and undo while writing a prompt?**

Vim calls copying "yanking". In NORMAL mode (press `Esc` to get there from INSERT), `yy` or `Y` copies the current line, and `yw`, `ye` and `yb` copy a word, to the end of the word, or backward. To put the text down again, `p` pastes it after the cursor and `P` pastes it before.

Undo is `u`, and `.` repeats whatever change you made last. For tidying up a multi-line prompt, `>>` indents the line, `<<` dedents it, and `J` joins lines.

As an example, `yy` followed by `p` copies a line and pastes it, and `u` takes that paste back.